`stream.accumulated_message` is the Anthropic Ruby SDK's message-accumulation helper: after a `.stream()` call to the Claude Messages API, it provides the complete `Message` collected from every event. Two other SDKs that also open streams with `.stream()` give the helper their own names. TypeScript calls it `stream.finalMessage()`, and Python calls it `stream.get_final_message()`.

```python
client = anthropic.Anthropic()

with client.messages.stream(
    max_tokens=1024,
    messages=[{"role": "user", "content": "Hello"}],
    model="claude-opus-5-6",
) as stream:
    message = stream.get_final_message()
```